The disk on Hannah's build machine is slowly filling with leftover working copies of her repository. They were created by Claude's helper agents during scripted runs, and earlier they were cleaned up.

Her scripts call Claude Code with `-p`, and the leftovers are old subagent worktrees, the git worktrees that subagents used. Claude Code 2.1.359 (January 5, 2027) changed `-p` sessions to leave old subagent worktrees in an untrusted repository in two cases: when the session uses `cd` to enter that repository, and when it opens the repository without `project` or `local` in `--setting-sources`.

Hannah's script starts in a parent folder and changes into the repository, which she had never trusted on that machine. Because the repository is her own, she trusts it, and that restores cleanup. This remedy is meant for repositories that are yours, so she does not apply it to the third-party checkouts on the same machine.